Over a semester, a high school chemistry teacher has taped a dozen sticky notes around his monitor, each holding a tip for working with AI. The tips don't connect to each other, and he would like one structure he can remember and explain to colleagues.

The 4D Framework of AI Fluency gives him that structure, and the Claude Academy course "AI Fluency for pK–12 educators" teaches it. The framework has four interconnected competencies: Delegation, Description, Discernment and Diligence. The opening part of the course, "Introduction and AI Fluency framework," defines AI Fluency and presents all four across 3 lessons. Later lessons pair them into two loops: Description-Discernment for creating high-quality outputs, and Delegation-Diligence for working ethically with AI. After the course he should be able to explain how the framework applies to his teaching practice.